**`MAX_CONCURRENT` versus `MAX_TOTAL_SUBTASKS`**

`MAX_CONCURRENT`, set to 10 in the Python version of Anthropic's orchestration mode example for the Claude API, caps the number of subagents (nested agent loops, one per subtask) in flight at any moment. The PHP port ignores it and runs subagents sequentially. `MAX_TOTAL_SUBTASKS` is a different limit: the most prompts that one call to the example's Workflow tool accepts. `run_workflow` applies it by slicing the list and counting what was cut:

```python
all_subtasks = normalize_subtasks(raw_subtasks)
subtasks = all_subtasks[:MAX_TOTAL_SUBTASKS]
dropped = len(all_subtasks) - len(subtasks)
```